If Claude Code declines a restart because work is still in progress or a Remote Control connection is active, your session continues unchanged and the process isn't relaunched. The step to take next is given in the text that Claude Code displays. This condition is the error `Can't restart while work is running or Remote Control is connected`.